The default kickoff pattern of the launch-your-agent skill is a grade-and-revise loop, the Claude Managed Agents feature called Outcomes, and the tutorial that teaches it is CMA_verify_with_outcome_grader. For an agent that must learn a customer's preferences and recall them in later sessions through memory stores, the matching tutorial is CMA_remember_user_preferences. A multiagent setup, with one coordinator and three specialists that each have a limited scope, is built in CMA_coordinate_specialist_team.